**Q: We've got our contract management system hooked up over MCP. What does the claude-for-legal vendor review skill do with that connection?**

When a CLM MCP (a connector to the team's contract management system) is connected, Anthropic's vendor-agreement-review skill in the claude-for-legal repository gives Claude three tasks after the review. First, check whether the counterparty already has agreements with the company, which may inform negotiating posture; the skill's example is "we already gave them 24-month cap on the last deal." Second, pull the workflow template that matches the agreement type. Third, offer to create the CLM record with the review memo attached and the approvers pre-routed. Record creation is framed as an offer to the user.